A developer building a code-review tool for a web agency wants Claude to work through many separate review jobs. Her first sketch redefines the model, prompt and tools for every job, and she wonders how to avoid the repetition.

Claude Managed Agents (beta) splits this into two steps in the PHP SDK (1.0.0 or later). First, create an agent, a reusable and versioned object that holds the model, system prompt and tools. Second, start a session that references that agent. A session needs an agent that already exists, so the order is fixed.

```php
// 1. Once, in setup
$agent = $client->beta->agents->create(
    name: 'Coding Assistant',
    model: 'claude-opus-5-6',
    system: 'You are a helpful coding assistant.',
);

// 2. Per job ($environment was created earlier)
$session = $client->beta->sessions->create(
    agent: $agent->id,
    environmentID: $environment->id,
);
```

She stores the agent ID and passes it to every later `sessions->create()` call, keeping `agents->create()` out of the request path.